A single circuit breaker protects Inference hooks, the Claude Enterprise feature that asks your AI security server for allow or deny verdicts. Failed prompt checks, failed tool call checks and failed file checks (beta) all count toward it. It trips on sustained webhook failures attributable to your server, and the trip stops checks of every kind. Administrators receive a notification in the claude.ai notification center when this happens. In shadow mode, no error counts toward the breaker.